**My manager wants a working demo by Friday: a chat window backed by Claude Managed Agents. Is there something I can clone rather than wiring it up from zero?**

Three things, in fact. Anthropic publishes app quickstarts for Claude Managed Agents (beta) in the `anthropics/claude-quickstarts` GitHub repository, under `managed-agents/`. Each is a complete, runnable application that pairs Managed Agents with a popular chat framework:

- `chat-sdk` uses Vercel's Chat SDK for a research analyst.
- `assistant-ui` uses assistant-ui primitives for a spreadsheet analyst.
- `copilot-kit-ag-ui` uses CopilotKit with the AG-UI adapter for a personal finance assistant.

They share one design. The framework draws the chat, and a managed session (a running agent instance) does the agent work server-side. If your team already knows one of those frameworks, start with the matching folder.